**Fast rollout or one department at a time?**

A nonprofit that wants to introduce Claude to a single department first is not behind schedule, and one that heads quickly for adoption across the whole organization is not rushing. Either pace is valid under the Claude for nonprofits partnership success guide for admins, which describes its framework as self-paced and rejects the idea of a single "right" implementation timeline.